`claude-in-chrome` is the MCP server entry under which Claude Code lists its browser tools, the ones that come from the Claude in Chrome extension integration. To see those tools, run `/mcp` in Claude Code, select `claude-in-chrome` from the list, and then select **View tools**. The list that appears shows the browser tools Claude can use.